**Q: Code review flagged my Claude web search tool entry as incomplete because it has no `input_schema`. Is the reviewer right?**

The reviewer is thinking of custom tools. Anthropic's Python example of streaming a Messages API response from Claude Opus 5.6 with web search declares the tool with three keys:

```python
tools=[{"type": "web_search_20250305", "name": "web_search", "max_uses": 5}]
```

It gives a `type` of `web_search_20250305`, a `name` of `web_search` and `max_uses` set to 5. Neither `description` nor `input_schema` appears.

Compare the custom `get_weather` tool in Anthropic's streaming tool use example. That definition has a `name`, the `description` "Get the current weather in a given location", and an `input_schema` with a required `location` string. An entry that matches the three-key form above follows Anthropic's web search example exactly.